Naming the segments in a metrics prompt for Claude Cowork means listing the cuts of the data that Claude should try, for example "plan, platform, and signup source." The list gives Claude a search order for isolating the driver of a change. As a result, the narrative points to the single segment that explains most of the move, not to a grid showing every possible cut.